A contractor's cafeteria-menu chatbot on `claude-sonnet-4-6` sends only the latest messages each turn, and it ran fine under her own account. Under the client's organization the same requests fail with a 400 error whose `error.details` reads:

```json
{
  "error_code": "thread_unsupported_request",
  "unsupported": ["hipaa"]
}
```

The bot relies on message threads, a beta feature of Claude's Messages API (`/v1/messages` with `thread`, beta header `message-threads-2026-08-12`) that keeps a conversation on the server briefly. Message threads are not eligible for HIPAA, just as they are not eligible for zero data retention. The value `hipaa` means that the organization has HIPAA readiness enabled, and threads do not support such organizations.

The fix is to leave `thread` out and send the full conversation on every request. The rejected call cost nothing: the API returns this error before the model runs, and no tokens are used.